A compliance lead at a lender worries about what an automated agent does when two records disagree, and whether anyone can later see why it chose one. Athena Intelligence CEO Brendon Geils spoke to that concern in Anthropic's case study on his company, where Claude Sonnet 4.5 handled most autonomous workflows and Opus 4.6 took high-precision compliance work. By his account, Claude makes professional-grade decisions about conflicting data sources, incomplete information and when to ask for clarification. He also noted that it explains its reasoning at every step, which is critical for audit, compliance and legal work. On the vendor behind the model, Geils said, "Anthropic's commitment to responsible AI aligns with our regulated customers' requirements and builds confidence among compliance teams."